**`Plugin "<name>" not found in marketplace "<marketplace>"`, but I know the plugin exists. What is Claude Code complaining about?**

Claude Code looked in your machine's copy of that marketplace's catalog, and the plugin name isn't there. Both `/plugin install <name>@<marketplace>` and `claude plugin install <name>@<marketplace>` can report this. It also appears when you haven't added the marketplace. If the message says that's the cause, follow the step it gives. If it doesn't, run this in your shell:

```shell
claude plugin marketplace update <marketplace>
```

An output of `Marketplace '<marketplace>' not found` means you need to add the marketplace first.